**No sandbox starts or resumes after a GKE upgrade**

When sandboxes neither start nor resume on self-hosted Claude Managed Agents, and GKE reached 1.37.2-gke.1325000 ahead of the Agent Sandbox `v1beta1` migration's end, look for a resource type that still records `v1alpha1`. Setting `status.storedVersions` to `["v1beta1"]` on the four Agent Sandbox CRDs corrects the record, though it risks unreadable objects and may call for Google Cloud support first. Next, rerun `kubectl api-versions | grep agents.x-k8s.io` until `v1beta1` stands alone. Then reinstall the sandbox chart for environments still on `v1alpha1`, and update owner references in the others. The dispatcher, which assigns sandbox pods to sessions, signals this condition by logging `failed to convert object version`.